**MCP Client and MCP Server compared**

The Model Context Protocol (MCP), an open standard created at Anthropic, connects AI to external systems through a two-sided approach. The two roles differ in who usually builds them and what the builder gains.

| | MCP Client | MCP Server |
|---|---|---|
| Typical builder | AI agents and chatbots, such as Claude | Applications such as Notion, Canva or Figma |
| Purpose | Connects the assistant to applications | Makes the application's tools and data available |
| Gain from one build | Access to thousands of MCP-compatible applications and community-built servers | Compatibility with any AI assistant that has implemented an MCP client |

On the client side, an AI assistant implements MCP and can then connect to thousands of applications, ranging from specialized coding tools to enterprise workflow platforms. It does not need a custom integration for each of them.

On the server side, the saving runs in the other direction. A company such as Notion, Figma or Asana builds a single MCP server, and that server works with every compatible assistant, where "compatible" means that the assistant has implemented an MCP client. Developers therefore need only one integration for all AI connections. Servers published by individual developers or by companies work with any MCP client.

Two further points apply across the roles. Because MCP is open-source, anyone can build a server or a client. A server also can sit behind an organization's firewall, and agents can reach it there through MCP tunnels.